**Q: I have several AWS profiles, and my config files aren't in the usual spot. Which profile does Claude Code read when it's running on Amazon Bedrock?**

The active profile is the one named by the `AWS_PROFILE` environment variable. If that variable isn't set, Claude Code uses the profile called `default`. For files in non-default locations, set `AWS_SHARED_CREDENTIALS_FILE` to point at your shared credentials file or `AWS_CONFIG_FILE` to point at your shared config file. A Bash or Zsh example with placeholder values:

```bash
export AWS_PROFILE=your-profile-name
export AWS_SHARED_CREDENTIALS_FILE=/path/to/credentials
export AWS_CONFIG_FILE=/path/to/config
```

This also affects the region: when neither `AWS_REGION` nor `AWS_DEFAULT_REGION` supplies one, Claude Code reads `region` from the active profile.